**Q: I've got two synthetic test cases out of the Claude Cookbook notebook. I need a lot more than that. How do I scale up?**

The recipe "Generate synthetic test data for your prompt template" (Claude Cookbook, August 2024, Python SDK) suggests two moves. First, run the generation code in a loop to produce more test cases, each one a set of made-up values for your template's `{{variables}}`. Second, edit the planning text further. That is the `<planning>` block, written before the values, which reasons about who would supply each variable in production and what a realistic value looks like. The notebook keeps it in `planning_text` and adds each generated case to a list:

```python
USER_EXAMPLES.append(extracted_variables)
```